**A fresh target and state for every attempt**

An MCP connector that accepts files from Claude should issue a new upload URL and a new `requestState` value on every first call it answers, even if it has already answered the same call. The reason is that the opening `tools/call` of an upload, the one that carries file details and no bytes, may reach the server several times. This behavior is part of the experimental MCP extension `io.modelcontextprotocol/files`, where breaking changes are expected.